`OutputConfig.builder()` attaches a raw JSON schema to a request in the Claude Java SDK. Its `.format(...)` method takes a `JsonOutputFormat` built around the schema. The finished `OutputConfig` goes to `.outputConfig(...)` on `MessageCreateParams.builder()`, and `client.messages().create(createParams)` sends it. The request uses structured outputs, so Claude's response follows the schema. Here `schema` is an already built `JsonOutputFormat.Schema`.

```java
OutputConfig outputConfig = OutputConfig.builder()
    .format(JsonOutputFormat.builder().schema(schema).build())
    .build();

MessageCreateParams createParams = MessageCreateParams.builder()
    .model(Model.CLAUDE_OPUS_5_6)
    .maxTokens(1024)
    .outputConfig(outputConfig)
    .addUserMessage("Extract the name: John Smith (john@example.com)")
    .build();

client.messages().create(createParams);
```